**Listing one project's chats requires user IDs**

To see which chats belong to a project, a Claude Compliance API client needs user IDs as well as the project ID. Start by enumerating users through List organization users. Then pass one or more of those IDs as `user_ids[]` alongside the project in a call such as `GET /v1/compliance/apps/chats?user_ids[]={user_id}&project_ids[]={project_id}`. The extra step exists because the `project_ids[]` filter on that endpoint requires a minimum of one `user_ids[]` value.